Lower effort buys cheaper, faster Claude API responses and pays for them in quality. On long coding tasks in Anthropic's tests, `medium` came in about 30% to 52% below `high` in cost, and `low` about two thirds below. Scores fell by up to 34 points depending on task and model, and by 3.3 points on one research agent. A companion lever re-runs only the failed tasks at higher effort. It cost about 40% less than all-`high` at the same pass rate or slightly better, though failures need a second attempt.